**Q: Lots of agents running in Claude Code. How do I see tokens per agent, and can I kill one?**

Use the `/workflows` command:

```
/workflows
```

It displays token usage for each agent individually, and you are able to stop an agent whenever you choose. This matters with dynamic workflows, the Claude Code feature that orchestrates agents, since they can spawn hundreds of them. The Claude Code article "Loop engineering: Getting started with loops" names `/workflows` as one of the commands for reviewing usage, next to `/usage` and `/goal` with no arguments.